An organization that wants Claude Code to load shared instructions, but would rather not ship a separate CLAUDE.md file, can put the instructions directly into its managed settings. The text becomes a managed memory entry that loads before user and project CLAUDE.md files. The key that carries it is `claudeMd`. It has no default value, and it does not belong in user, project or local settings, since only managed settings are in its scope.